**Path C1: importing and reading a STEP file**

Path C1 of the `rfq-to-quote` design step, in Anthropic's Claude for Manufacturing plugin, handles a STEP or other 3D file with no drawing and generates nothing: no sketch, extrude or change to the customer's geometry. With Fusion, the STEP is imported into a new document, with integrity checks before and after; this import is unverified. Bodies, bounding box, volume and faces are read read-only. Recognised holes, pockets and faces are readings to confirm at Gate 3, and every datum is `inferred` because a STEP file identifies none.

```
origin: customer_step
cad_backend: fusion
```

A line that also has a drawing is C2.